Financial Analysis is part IV of the investment committee memo format in the ic-memo skill, which lives in Anthropic's anthropics/financial-services repository. At 2-3 pages it is the longest part of the memo. It covers four topics: historical performance (revenue, EBITDA, margins and cash flow), quality of earnings adjustments, working capital analysis, and capex (capital expenditure) requirements.